An application security lead at an online ticketing company has a scanner report full of theoretical weaknesses. What she needs is to learn which holes an attacker could actually use in the running product, and what to change to close them.

Chainguard's offering on Claude Marketplace splits that work in two. First, Mythos hunts for exploitable vulnerabilities in a live build of the customer's application, working through Chainguard's harness, the setup that runs the hunt against that build. Second, Chainguard builds custom remediation recommendations for the vulnerabilities that prove reproducible, across first-party code and open source dependencies. In her case, Mythos would do the searching against a live build of the ticketing application, and Chainguard would write the recommended fixes. Chainguard describes the result as giving teams "a path to secure code."